**How does Anthropic sort the cookies on its sites, and is the published list fixed?**

Anthropic divides the cookies on its websites into three groups: Necessary cookies, Analytics cookies and Marketing cookies. Each group has its own table in the Anthropic Privacy Center, giving the cookie name, purpose, domain, whether it is first or third party, and its lifespan. The list is not fixed, because Anthropic may update those tables from time to time, so a copy saved earlier can fall out of date. For the fuller explanation of how and why Anthropic uses cookies, read Anthropic's Cookie Policy, since the tables offer only brief descriptions.